A roadmap can be laid out as Now/Next/Later, organized by quarterly themes, or aligned with OKRs (objectives and key results). All three formats are supported by one command in Product Management, a plugin listed in the Claude marketplace on claude.com. A product manager who wants to plan or reprioritize a roadmap with that plugin uses `/roadmap-update`.